An organization that brings in a new member or moves someone to a higher seat type in the middle of a billing period does not wait for the next cycle to pay. The charge arrives right away and is scaled to the time left in the period. This is how the Claude Team plan bills added members and seat upgrades: an immediate, prorated charge.